**Fetching the allowed values of a key that allows everything**

A tool that builds a picker for each project tag key might request every key's values from the Claude Admin API (project tags are in beta). That works badly for keys that take any value: listing their values is refused, and so is adding one. With these keys, a value goes onto a project without being added first. The refusal is a `400` error whose `error.details.error_code` is `tag_key_not_list`.